**Q: I added my own connector to Claude, and the card for my iPhone widget says it "Can't reach" it. Any fix? I also wanted to pull from a site that needs a key.**

For the first problem, rename the connector. When the card for a custom widget in Claude for iOS says it "Can't reach" a connector you added yourself, give that connector a short, plain name and try again.

The second may not be possible, because some widgets can't use sites that need a key. Both points apply to the custom widgets that Claude makes for iPhone and iPad, which are in beta on the Pro, Max, and Ultra plans.